# Worked example: two tickets about one design system in Claude Desktop on 3P

An IT administrator at Acme published a design system, a plugin holding brand templates for Design and Slides, to users of Claude Desktop on third-party (3P). The plugin `acme-events` lived in the marketplace `acme-brands`.

**First ticket: "Acme Events isn't in my Settings."**

The administrator opened `main.log` in the app's logs folder on the user's computer and searched for `acme-events`. For a missing design system, the log may pair the plugin's name with `unpinned`, `external` or `unverified`, and each of those words names a particular repair. Here the search returned no line at all.

An absent line calls for three checks. The administrator confirmed that the computer could fetch the repository. Next came the switches: Artifacts was on, and so was Slides, which satisfies the requirement of Artifacts plus Design, Slides, or both. The last check, the spelling of `plugin@marketplace`, found the fault:

```json
{
  "artifactsDesignSystemPlugins": ["acme-event@acme-brands"]
}
```

The entry was corrected to `acme-events@acme-brands`. After the user restarted Claude Desktop, the design system was listed.

**Second ticket: "It's listed now, but Claude can't read it."**

This is a different symptom with its own check: the name of the folder inside the plugin. Claude Desktop expects the design system's folder to be named `design-system`. The repository had it as `designsystem`. The administrator renamed the folder, raised `version` in plugin.json because the files had changed, and set the marketplace's `ref` to the new full commit.